**Q: We're estimating the work to switch our Zoom Windows Meeting SDK app to Custom UI mode. A colleague says that comes to 13 callback methods over four interfaces. Is that correct?**

Yes, for SDK v6.7.2.26830. The Virtual Method Implementation Guide in the partner-built Zoom plugin for Claude says the Custom UI event interfaces are required when you use Custom UI mode (`ENABLE_CUSTOMIZED_UI_FLAG`), and it counts their methods as follows:

| Interface | Methods |
|---|---|
| `ICustomizedUIMgrEvent` | 3 |
| `ICustomizedVideoContainerEvent` | 6 |
| `ICustomizedShareRenderEvent` | 3 |
| `ICustomizedImmersiveContainerEvent` | 1 |
| **Total** | **13** |

The video container interface accounts for the largest share, with 6 methods, and the immersive container interface has just 1. Other SDK versions may require different methods, so the figure of 13 is tied to v6.7.2.26830.